**Q: I figured you judge a RAG app just by whether the final answers are right. Is that how Anthropic's cookbook example does it?**

Final-answer correctness is only one of its measurements. The Claude Cookbook's retrieval augmented generation (RAG) guide, published July 2, 2024, scores a system on five metrics in two groups.

Four of them look at retrieval, the step that pulls document chunks from the knowledge base: Precision, Recall, F1 Score and Mean Reciprocal Rank (MRR). The fifth, End-to-End Accuracy, is the one you have in mind, and it covers the whole pipeline through to the generated answer.

The guide calls it critical to evaluate the retrieval system and the end-to-end system separately, so it reports the four retrieval numbers alongside the accuracy figure.